A platform engineer at a game studio, Theo, is a Claude Tag admin with full management permission. He needs Claude in a new Slack channel to reach the S3 bucket that another channel already uses. His plan was to connect the same IAM role again under a fresh bundle, but the **Connect an AWS role** dialog answered "This role is already connected in the bundle".

A second connection is the wrong route, because Claude Tag allows each AWS role to be connected in one access bundle only. The connection applies wherever its bundle applies. Theo should take the existing bundle that holds the role and apply it to the new channel. Claude uses the role in the channels where its bundle applies, within the limits for channels with guests and Slack Connect channels. New threads there pick up the connection on their own.